When a new flagged payment arrives, Tomás, a fraud analyst, digs through old cases for ones that mean the same thing even when worded differently. He wants only cases that someone has already ruled on, and he would like an agent to do the digging.

Vector search fits this job. In the Claude Cookbook's MongoDB Atlas example for Claude Managed Agents, the Python function `build_vector_pipeline` builds a `$vectorSearch` stage that provides semantic recall: it returns the documents whose embedding is nearest the query vector. The stage also filters on the `status` field to decided cases, so a pending case finds decided precedents. `status_in` defaults to the example's `DECIDED_STATUSES`.

```python
{
    "$vectorSearch": {
        "index": vector_index,
        "path": "embedding",
        "queryVector": qvec,
        "numCandidates": candidates or max(50, limit * 10),
        "limit": limit,
        "filter": {"status": {"$in": list(status_in)}},
    }
}
```